**A long chat that resends everything**

By the fiftieth turn of a chat on the stateless Claude Messages API, the client uploads all the earlier messages once more, and the API validates and tokenizes them once more. The same repetition happens in an agent that runs many rounds of tool calls. Having the server hold the history for a short time avoids this: payloads stay compact, and the wait for the first token is lower and more consistent while the history grows. The beta feature for it is the message thread, set with the `thread` field.